A front-end developer named Tomás copies an install line from a blog post and types `/plugin install <plugin>@claude-plugins-official` into his Claude Code session. Claude Code answers with `Marketplace "claude-plugins-official" not found`, and he wonders whether the plugin was withdrawn.

The message concerns the marketplace, the catalog that Claude Code installs plugins from. It means the official marketplace isn't registered on his machine yet, so Claude Code has nothing by that name to install from. He registers it in the same session:

```text
/plugin marketplace add anthropics/claude-plugins-official
```

Running `/plugin marketplace list` shows the marketplace once the add has worked. Tomás then types the original `/plugin install <plugin>@claude-plugins-official` line again.